**The `running` status and runtime cost in Managed Agents async tools**

The `running` status determines runtime cost in a Claude Managed Agents session created with async tools: runtime accrues whenever the session has that status. This includes stretches in which the agent does nothing except wait for one of its scripts or for a call that the server runs. Runtime can also accrue while the server has paused scripts because a lot of output is still unread by the agent. A call that waits on your client is different. Once nothing else runs and the session is idle, that call accrues no runtime.